**Splitting artifact counts by product, user or group**

Artifact activity in the beta organization Analytics API of the Claude API comes as one row per (`artifact_type`, `is_shared`) bucket on a given day. A finer breakdown is requested through `group_by[]`, using `product`, `user_id` or `rbac_group_id`. The flat group keys then divide every row further, and each count applies only to its cut. These three dimensions are the values of `BetaAnalyticsArtifactGroupBy`.

```
group_by[]=product
group_by[]=user_id
group_by[]=rbac_group_id
```